How does a Python script authenticate to the Claude API when no key appears anywhere in its code? It relies on the environment. The developer sets `ANTHROPIC_API_KEY`, sets `ANTHROPIC_AUTH_TOKEN`, or has a profile from `ant auth login`, and the Anthropic Python SDK picks up the credential. Hardcoding a key is to be avoided, and on a developer's own machine this environment-based route is the recommended choice. The call that triggers it is the constructor with nothing passed in, `client = anthropic.Anthropic()`.